When a remote MCP server changes its tools mid-conversation, a multi-turn Claude application using the beta MCP connector has a platform-dependent choice. Pinning the tool list is possible on the Claude API and on Claude Models on Google Cloud (Anthropic managed), through beta `mcp-client-2026-09-15`. Anywhere else, the fallback is to have the affected thinking blocks dropped. Where the platform offers beta `thinking-binding-controls-2026-08-01`, that behavior comes from giving `thinking.block_binding.prefix_mismatch_behavior` the value `"drop_block"`.